`approve(&call.name, &call.input)` is where a Rust event loop for Claude Managed Agents (beta) decides on a tool call that has paused for approval, which can happen under the `auto` permission policy. The developer writes `approve`. It can put the question to a person, or it can apply a rule of the developer's own to the tool's name and input. Two limits apply to any implementation: it should deny when nobody is watching the run, and it should never allow every paused call.